Running setup again and creating `tunnel-tls` again are the two remedies for a Claude Enterprise MCP tunnel on Helm whose server certificate Secret is gone or has lost a key. Fix it without delay, because during a stalled rollout the old pods serve only until they restart. The new-pod status that prompts this check is `Init:0/1`.